Picture a Java program that sets `authToken` in code while the machine exports `ANTHROPIC_API_KEY`. With Anthropic Java SDK v2, a builder that also read the environment could send the discovered value alongside the chosen credential or in its place. SDK v3, for Claude API version `2026-10-21`, sends only what the code set, and it skips profiles on disk too:

```java
AnthropicOkHttpClient.builder().authToken(authToken).fromEnv().build();
```

Swapping the two calls gives the same result. An environment credential is used only when the builder has none of its own; that is when `fromEnv()` provides one.